**So if I switch my plugin off with `enabled: false` in its settings file, the plugin-dev example script simply stops with a success status?**

It does. The complete example in `parsing-techniques.md`, in the plugin-settings skill of Anthropic's plugin-dev toolkit for Claude Code, makes a quick exit when the plugin is disabled. The check comes after the settings from `.claude/my-plugin.local.md` have been loaded and validated, and before any settings-based logic runs:

```bash
# Quick exit if disabled
if [[ "$ENABLED" != "true" ]]; then
  exit 0
fi
```

`ENABLED` holds the value of the `enabled` frontmatter field. Because the earlier validation resets any value other than `true` or `false` to `true`, a value of `false` is what reaches this `exit 0`.